**How do I get traces out of `ant`?**

*We run an OpenTelemetry collector. How do I turn on tracing in the Anthropic CLI?*

Set an environment variable. Version 1.41.0 of the Anthropic CLI (`ant`), released 2026-10-14, added native OpenTelemetry tracing. Spans are exported when either `OTEL_EXPORTER_OTLP_ENDPOINT` or `OTEL_EXPORTER_OTLP_TRACES_ENDPOINT` is set:

```
export OTEL_EXPORTER_OTLP_ENDPOINT="<your collector endpoint>"
```

One of the two variables is enough. When neither is set, tracing is off and no spans are exported. If your collector receives nothing, confirm that you are on 1.41.0 or later and that the variable is present in the environment where `ant` runs.